Planning an approach, getting unstuck and reviewing work before wrapping up are the moments when an agent benefits from asking another model for direction without ending its turn. Claude Managed Agents (beta) supports this for the primary thread of a session. The model it consults is called the advisor, and a developer turns it on through the `advisor` member of the agent's `multiagent` block, with `type` set to `"enabled"` and `model` set to the ID of the model that should give the advice.